**Q: I assumed skills and Claude Managed Agents sessions were owned by the Google Cloud project as a whole. Is that how Claude Models on Google Cloud (Anthropic managed) works?**

No, they're owned by a workspace. In Claude Models on Google Cloud (Anthropic managed), files, skills, batches, Claude Managed Agents sessions, and other workspace resources belong to the workspace whose ID you set for the request.

Each workspace has its own ID beginning with `wrkspc_`, such as `wrkspc_01AbCdEf23GhIj`. A skill created by a request that carries that ID belongs to that workspace, while a request set to a different ID creates its resources in the other workspace. Permissions are a separate matter: IAM roles are granted on the project and apply to all of its workspaces.